**What span name should I search for to find Message Batch requests in my traces, and when do they show up?**

Search for `anthropic.messages.create`. The Claude Platform release notes of December 10, 2026 said that the Claude API emits these spans for the requests in a Message Batch, and that it emits them when it processes those requests.

Two consequences are worth planning for. Volume is the first: a large batch can send many spans to your telemetry destination. Content is the second: with the Full content setting, the spans include the prompts and replies of the batch's requests. If you don't want them for a given batch, send its create request with a `traceparent` header whose sampled flag is off.